**Q: What was going wrong for teams that tried to put autonomous coding agents into production, in Warp's telling?**

Anthropic's Warp case study says these teams ran into new problems as agentic coding accelerated, both locally and in the cloud. Locally, the terminal was the natural home for development work but wasn't built for it. In the cloud, running agents meant stitching together a complex infrastructure with four parts: environments for agents to run, visibility into agent actions, tools to steer agents, and ways to continue work locally. Olivia Johnston, Senior Product Marketer at Warp, said the company's mission of helping developers ship great software hadn't changed, adding, "What's changed is what supporting developers actually looks like today."